**Q: I had a custom command at `.claude/commands/frontend/component.md`. I typed `/component` after a July 2025 Claude Code update and the name had changed. Why?**

Claude Code 1.0.45 (July 10, 2025) restored namespacing in custom slash command names based on subdirectories. The folder name became a prefix, so your file turned into this command instead of `/component`:

```
/frontend:component
```

Custom slash commands picked up two more features later that month. Version 1.0.54 (July 19, 2025) added `argument-hint` to the frontmatter of command files. Version 1.0.57 (July 23, 2025) added support for specifying a model in slash commands. The rename you ran into came from 1.0.45 alone.